A language-tutoring site shows explanations from Claude Opus 5.6 (`claude-opus-5-6`) as they are generated. Its Python backend guesses whether an explanation was cut off by checking for a final period, which is unreliable.

The Claude Messages API reports the cause directly in `stop_reason`, the field that says why generation stopped. With the Anthropic Python SDK, the backend opens a stream, loops over the events, and reads `event.delta.stop_reason` when the event type is `message_delta`:

```python
client = anthropic.Anthropic()

with client.messages.stream(
    model="claude-opus-5-6",
    max_tokens=1024,
    messages=[{"role": "user", "content": "Explain the Spanish subjunctive."}],
) as stream:
    for event in stream:
        if event.type == "message_delta":
            stop_reason = event.delta.stop_reason
            if stop_reason:
                print(f"Stream ended with: {stop_reason}")
```

The `if stop_reason:` line confirms that the value is set before the code uses it. A value of `max_tokens` means the explanation reached the 1024-token limit, so the punctuation check can be deleted.